**Not every unmarked profile should be marked**

Imagine three user profiles with a blank Enterprise Frontier Safeguards (EFS) status and no eligibility mark. The first belongs to a customer your platform found eligible, the second to a customer you haven't found eligible, and the third covers your entire application. Only the first customer goes through the procedure to create and mark the user profile. The second doesn't meet the eligibility condition, and the application-wide profile must not be marked.